After changing an agent configuration, a DevOps contractor worries about two mistakes: giving the coordinating agent more powers than it should have, and leaving a stray comma that breaks a data file.

The pre-PR checks in `anthropics/claude-for-legal` cover both, in addition to schema validation with `claude plugin validate`:

```bash
python3 scripts/lint-tool-scope.py

python3 -c "import json,glob; [json.load(open(f)) for f in glob.glob('**/*.json', recursive=True)]"
```

The first command is the cookbook tool-scope lint. It checks the managed-agent cookbooks so that orchestrators, the top-level agents defined in `agent.yaml`, do not over-grant tools. Under its rules an orchestrator gets local-only tools, while MCP and write tools belong to specific subagent leaves. The second command is a sanity check: a Python one-liner that finds every file matching `**/*.json` and loads each one with `json.load`. He runs both locally before opening the pull request.